A small business owner who needs a quarterly estimated tax summary or a 1099 prep package receives a document that opens with a not-tax-advice line inside its own header; saying it only in chat is not enough. The quarterly summary is called Path 1 and the 1099 package is called Path 2. Those two formats and the header rule belong to tax-season-organizer, a skill in the Small Business plugin that Anthropic publishes on GitHub in anthropics/knowledge-work-plugins.